Claude Haiku 5.5 reads `thinking` blocks that were produced by Claude Sonnet 5, Claude Opus 4.8, Claude Haiku 4.5 and earlier models. It does not read blocks from Claude Opus 5, Claude Opus 5.5, Claude Sonnet 5.5, or any Claude Fable or Claude Mythos model. Reading a block means that the earlier reasoning, replayed in the conversation history, is fed to the model. Each block's `signature` records the model that produced it, which lets the Claude API decide whether Claude Haiku 5.5 can use it.